**`claude plugin marketplace add --scope project`**

Run from your shell inside a repository, this Claude Code command shares a plugin marketplace with everyone who works in that repository:

```bash
claude plugin marketplace add your-org/your-marketplace --scope project
```

It needs to be run only once. The command writes `.claude/settings.json`, which you then commit. After that, Claude Code registers the marketplace for each teammate who trusts the folder.